Charlie Flanagan, Chief AI Officer of Balyasny Asset Management, argued in September 2026 that the direction of travel is toward more capable agents taking longer-running, multi-step actions, and that this "makes governance more important, not less." He also said every enterprise should be developing a strategy to move toward a hosted-agent model, one that allows enterprise management and enforcement while maximizing the utility of agents for users.